Claude Tag is a prerequisite for the Claude Code self-hosted Agent Proxy (public beta). It must be set up and turned on so that the **Bundles** tab appears, and an Owner or a Claude Tag admin must be available to save bundles. A bundle allows hosts for sessions and can carry credentials. In a finished setup, the bundles apply to your runners' sessions, allow each host those sessions need, and include a credential wherever a host requires a sign-in.